`${user_config.*}` has been rejected inside shell-form commands since Claude Code 2.1.207, as a shell-injection fix. The rule applies to plugin hooks, plugin monitors and the MCP `headersHelper`. A hook that needs such a value should switch to exec form, which uses an `args` array, or read `$CLAUDE_PLUGIN_OPTION_<KEY>`. Monitors and `headersHelper` have a different route: they read the value inside the script, from a config file or from the server's `env` block.